Halfway through a long working session, a data analyst decides to let a colleague text his assistant. He would rather not quit and relaunch just to make the change stick.

He doesn't need to. The iMessage channel plugin for Claude Code (`imessage@claude-plugins-official`) re-reads its access policy file, `~/.claude/channels/imessage/access.json`, on every inbound message. Changes made with `/imessage:access` therefore take effect immediately, with no restart. He runs the allow command with his colleague's handle in place of this sample number:

```
/imessage:access allow +15551234567
```

The colleague's next text is checked against the updated file. Changing the policy itself works the same way, for example with `/imessage:access policy allowlist`, which applies from the next incoming message.